**Feedback data retention on Claude consumer plans**

Feedback data is the data associated with a submission that a user sends to Anthropic, for example through the thumbs up/down button or in a bug report. For Claude's consumer products, such as Claude Free, Pro and Max, including Claude Code used from accounts on those plans, Anthropic retains the data associated with that submission for 5 years.